**We're on a Team plan. I selected "Cowork" and asked Claude to click through an app on my screen, and it couldn't. What am I missing?**

You're asking for computer use, where Claude clicks, types, and navigates your screen directly. On Team and Enterprise plans, it doesn't work in tasks started with the "Cowork" option. It works in the new Claude experience, which combines chat and Claude Cowork, once an owner turns it on. It is also in beta on those plans and rolling out to organizations gradually, so yours may not have it yet.

Computer use is available on Pro, Max, and Ultra plans. It needs the Claude Desktop app open on your machine, even when the session runs in the cloud.